A biophysicist is fascinated by one cellular phenomenon and feels little loyalty to the yeast strain or the assay he trained on. He asks whether he has to stay with them. The Parameter Fixation Strategy reference in Anthropic's bio-research plugin offers a strategy for him: fix the question and let the system and tool float. The question is the biological phenomenon being studied, and floating parameters are the ones allowed to change.

The reference says this suits someone who cares deeply about a biological phenomenon. It enables testing across systems and using the best tool for each. The illustration it gives is: "I want to understand phase separation; I'll study it wherever it's clearest".

In practice he states the phenomenon as his one firm commitment, then chooses organisms or cell types by how clearly they show it and selects a method for each.